**How often do I resend the orchestration mode reminder to Claude?**

*Every turn? Once?*

Neither; it depends on which reminder. An orchestration mode on the Claude API is a session switch for default fan-out to parallel subagents, signaled by mid-conversation system messages (on models and platforms that support them). Anthropic's example uses three such messages, each with its own schedule:

- `MODE_ENTER`, the full text, goes out a single time, at the moment the mode is turned on.
- `MODE_REFRESH`, a one-liner, is repeated only after several user turns have passed.
- `MODE_EXIT`, the exit notice, goes out a single time when the mode is turned off.

A constant controls the refresher spacing in the Python version:

```python
TURNS_BETWEEN_REFRESHERS = 10
```